Kofi's chart of failing MCP server connections in Claude Code has one huge bar labelled "third-party", and he can't tell whether one plugin is broken or five.

The label comes from `plugin.name` on the OpenTelemetry event `claude_code.mcp_server_connection`. When `is_plugin` is `true`, meaning a plugin provides the server, the event includes `plugin.name` and `plugin_id_hash`. For third-party plugins, `plugin.name` is the literal string `"third-party"` unless `OTEL_LOG_TOOL_DETAILS=1`. Plugins from official Anthropic marketplaces and the built-in bundle are identified by name.

Kofi has two fixes. He can group by `plugin_id_hash`, a stable hash of the plugin name and marketplace that separates plugins without exposing their names. Or he can set `OTEL_LOG_TOOL_DETAILS=1` to see the real names. Both attributes flow to his organization's own monitoring backend and are not sent to Anthropic.